The result of `prompts/get` in the Model Context Protocol (MCP, version 2026-07-28) contains messages that the AI application adds to the conversation. It has a `resultType`, a `description`, a `messages` array whose entries carry a `role` and `content`, and a `_meta` object identifying the server through `io.modelcontextprotocol/serverInfo`. The message text in this travel server's response is shortened.

```json
{
  "jsonrpc": "2.0",
  "id": 4,
  "result": {
    "resultType": "complete",
    "description": "Guide through vacation planning process",
    "messages": [
      {
        "role": "user",
        "content": {
          "type": "text",
          "text": "Plan a vacation from New York to Barcelona..."
        }
      }
    ],
    "_meta": {
      "io.modelcontextprotocol/serverInfo": {
        "name": "travel-server",
        "version": "1.0.0"
      }
    }
  }
}
```